Three conditions call for talking to the Anthropic account team before linking a cloud account on Claude Platform: the organization offers zero data retention (ZDR) to end customers, the account already has ZDR, or the account already has a data retention exemption. An organization in any of these positions makes that contact ahead of linking. The linking setup itself opens with a step named check for reasons to wait.